"Which contract covers this, and is it generally available?" The question comes from the procurement manager at a maker of fleet dispatch software, after engineering proposes putting staff prompts to Claude under the same protections that the company passes on to trucking clients.

Engineering's proposal is Enterprise Frontier Safeguards (EFS) on Claude Platform, applied to an internal organization, the separate organization where employees use Claude. Both parts of the question have short answers. EFS is in beta. It is available under the company's agreement with Anthropic, such as the Internal use only terms, the Commercial Terms of Service (https://www.anthropic.com/legal/commercial-terms), and the Service Specific Terms (https://www.anthropic.com/legal/service-specific-terms). The manager can log EFS as a beta in the vendor review and read whichever of those agreements the company holds.